A new compliance analyst is sorting a folder of past letters sent to people who asked to see, erase or fix their personal information. Some letters say yes, some say no, and some only ask for more time. He wants a way to group them. The `/legal-response` skill in Anthropic's Legal Productivity Plugin calls such inquiries data subject requests (DSRs) and divides the responses into six sub-categories.

They are acknowledgment of receipt, identity verification request, fulfillment response (access, deletion, correction), partial denial with explanation, full denial with explanation, and extension notification. Both kinds of denial come with an explanation. The skill's example DSR template leaves one slot for the part that varies:

```
[Acknowledgment / verification request / fulfillment details / denial basis]
```

Responses generated by the skill are not legal advice and should be reviewed by qualified legal professionals before sending.